**When to use meta-summarization for legal documents with Claude**

*My sublease agreement fits in Claude's context window, so chunking is pointless for me, right?*

It is optional in your case, but it can still help. Meta-summarization means splitting text into chunks, having Claude summarize each one separately, and merging those results into a final summary. When the entire document fits in the context window, the amount of text one request can hold, the technique isn't strictly necessary. Even so, it often captures additional important details that a single-pass summary missed.

Two situations make it essential: a document that exceeds Claude's context window, and a job where multiple related documents are summarized together. For an agreement that fits, you can run both approaches through the Claude API and compare the summaries.